Amara manages the product for a language-practice app in which learners chat for an hour at a stretch. Her team wants to summarize the older part of each conversation, and her worry is the learner's experience: she does not want the summarizing step to sit in the foreground of a lesson.

On-demand compaction on the Claude API addresses this, because the request can run in the background. Compaction is the summarizing of earlier messages, and the on-demand form lets the application pick the moment. Amara's developers send a request with the top-level `compaction` parameter, let it run in the background, and receive a signed compaction block that summarizes the messages they sent. Later requests start with that block in place of those messages. Anthropic announced the feature on September 14, 2026, in beta on select models, with the `compact-2026-09-04` header.